A small startup has turned its code-review agent into a web service that customers call throughout the day. Lena, the backend engineer, built it on the Claude Agent SDK and wants each agent conversation kept in the backend her team already operates. She has started sketching her own scheme for copying messages out by hand.

Session storage is the Agent SDK feature meant for this situation. When an agent is deployed as a service, session storage lets you persist sessions to your own backend. A session is one agent run, identified by a session ID that the SDK returns in the final `ResultMessage` as `session_id` and that can be saved for resuming later.

Lena can drop her sketch and adopt session storage, alongside Anthropic's "Hosting the Agent SDK" guidance for the deployment itself.